`SubagentStart` and `SubagentStop` are Claude Code hook events whose `matcher` filters on agent type, and both accept the same values. These include `general-purpose`, `Explore`, `Plan`, the names of your custom agents, and plugin-scoped names written like `^my-plugin:reviewer$`. A plain name such as `Explore` is compared as an exact string.

```json
{
  "hooks": {
    "SubagentStart": [
      {
        "matcher": "Explore",
        "hooks": [
          { "type": "command", "command": "/path/to/on-subagent.sh" }
        ]
      }
    ]
  }
}
```